**I've been doing front-end work for a year, and responsive design still feels like a loop of tweak, test, fix. Is that how most people do it?**

It is, according to Anthropic's article "Build responsive web layouts" (October 10, 2025). The article says most developers iterate: they write base styles, add media queries for common breakpoints (viewport widths at which the styles change), test manually across devices, fix what breaks and repeat. In Anthropic's assessment the process works, but it consumes significant time and edge cases still slip through. Layout failures, such as a three-column card grid that looks right on desktop and becomes illegible on tablets, typically surface in late-stage testing or in production.